**Q: Since the workspace is already tied to the customer, I can drop their profile ID from individual requests now, yes?**

No, keep sending it. Once you have verified a customer-linked Enterprise Frontier Safeguards (EFS) workspace on Claude Platform, that customer's traffic needs two things: it goes through the linked workspace, and every request carries the customer's user profile ID. That is the same ID that linked the workspace, set as `user_profile_id` if you created it with the Admin API.

Routing matters along with the ID. A workspace without the link will accept the customer's requests too, but it handles their data with its own key, bucket, and retention settings.